How large can the upload be when you bring a certificate authority (CA) to an MCP tunnel in Claude Enterprise? The maximum is 8 kB. Size is only one check, though. A bundle of several certificates is out even when it is small, because exactly one PEM-encoded certificate is expected, and a signature weaker than SHA-256 is out too. These conditions come from the File and Signature requirements for the CA certificate.